A spreadsheet maintained by hand tracks the assistants of a chain of climbing gyms: their IDs, and a column of notes about revisions. It is always out of date, and the new developer wants a script that asks the platform instead.

Claude Managed Agents (beta) exposes three read endpoints for agents, which are saved configurations:

- ListAgents, `GET /v1/agents`, lists the agents and replaces the ID column.
- GetAgent, `GET /v1/agents/{agent_id}`, returns the details of one agent.
- ListAgentVersions, `GET /v1/agents/{agent_id}/versions`, lists the versions of that agent and replaces the revision notes.

Raw HTTP requests need an API key, an `anthropic-version` header and `anthropic-beta: managed-agents-2026-04-01`. In Go the calls are `client.Beta.Agents.List`, `client.Beta.Agents.Get` and `client.Beta.Agents.Versions.List`. Python and TypeScript use `client.beta.agents.list`, `client.beta.agents.retrieve` and `client.beta.agents.versions.list`.